**Analyzing preprint platform growth and readership with Claude**

Questions about how many preprints are submitted, how the cumulative total grows, and how often abstracts and full texts are viewed or PDFs downloaded call for figures that cover the whole platform over time. A prompt such as "Analyze preprint submission trends and usage statistics for platform growth over time" asks for them. Claude's bioRxiv connector supplies these metrics through `get_content_statistics` and `get_usage_statistics`.